Pendo, the product analytics company that built Novus on Claude Managed Agents, learned quickly that it is not a coding agent company and does not want to be one, according to Chief AI Officer Zain Lakhani. He said Pendo wants to offload the bulk of the intelligence onto a cloud agent and leaves the coding and reasoning to Claude. Pendo injects its own expertise: how to instrument product analytics for a rapidly evolving product, how best to use that data, and what good product usage looks like.